**Context that lasts beyond the current turn**

Picture a coding agent that is well into a Claude Managed Agents (beta) session when the application wants to tell it, at the system level, that the team has switched to a new branch naming convention. The note should hold now and on every turn that follows. The application builds an ordinary SendEvents body, with its `events` array, and changes the event's type from the one used for user text (`user.message`) to `system.message`. Before relying on this, confirm that the agent's primary model supports the event, since only some models do.